**How to manage one service account through the Claude API, from creation to archive**

These steps cover the operations the Claude API offers for a single service account. Each call needs an OAuth access token with the `org:admin` scope; an Admin API key will not be accepted at any step.

1. Create the account by sending a POST to the collection path.

```
POST /v1/organizations/service_accounts
```

2. To see the service accounts, send a GET to that same path, which lists them.

```
GET /v1/organizations/service_accounts
```

3. Retrieve one account by appending its identifier, written as `{service_account_id}` in the path.

```
GET /v1/organizations/service_accounts/{service_account_id}
```

4. Change the account with a POST to that identifier path. Updates use POST, and the path is identical to the one used for retrieval, so only the method distinguishes the two calls.

```
POST /v1/organizations/service_accounts/{service_account_id}
```

5. Archive the account with a POST to its `archive` sub-path.

```
POST /v1/organizations/service_accounts/{service_account_id}/archive
```

Three of these five operations use POST: creating, updating and archiving. They differ by path. Creation goes to the bare collection, an update goes to the account's identifier, and archiving adds `/archive` after the identifier. The two GET operations likewise differ only by whether an identifier is present.